**Q: Both `low` and `high` are allowed with thinking off, so why does the Claude API complain when a user moves our "speed" slider between them mid-chat?**

Each level is allowed, but the switch isn't. On Claude models that limit effort while thinking is off (via `"disabled"` or `"between_tools"`), changing effort partway through a conversation returns a 400:

```text
messages.N: output_config.effort 'low' differs from the 'high' in effect before it; effort cannot change when thinking is disabled on this model. Use effort 'high', or enable thinking.
```

The `messages.N` position points to the message that set the new level. For your slider, choose one design. You can lock it for the conversation at a single level, `high` or below, and keep thinking off. Or you can omit `thinking` or send `thinking: {"type": "adaptive"}`, which lets effort vary between turns. These models reject `"enabled"`.